**Exploring a built Node MCP server manually**

Sometimes a developer wants to look around a Node MCP server interactively, apart from running a scripted test. Once the server has been built to `dist/index.js`, a single command brings up a UI for that purpose: `npx @modelcontextprotocol/inspector node dist/index.js`. The last part, `node dist/index.js`, is the command that starts the server, and the first part runs the MCP Inspector. Anthropic's mcp-builder skill, in the anthropics/skills repository, gives this command in its guide to building servers with v2 of the MCP TypeScript SDK.